**Workspace by credential type in the Anthropic Terraform provider**

Federation profiles, logins, and workspace-scoped Developer API keys each give the Anthropic Terraform provider its workspace differently. The first two rows exclude credentials whose only OAuth scope is `org:admin`.

| Credential | Acts in |
| --- | --- |
| Federation profile | The workspace of its rule. For a rule covering several or all workspaces, the profile file's `workspace_id`, not the provider block's. |
| Login | The workspace chosen at sign-in, or else the organization's default workspace. |
| Workspace-scoped Developer API key | The workspace that the key is scoped to. |